# Habitual Proposal Writing Compared with the proposal-builder Rules

Anthropic's Small Business plugin contains a proposal-builder skill that tells Claude how to draft customer proposals. Several of its rules are stated as a contrast between a common habit and a replacement.

| Part of the proposal | What the skill rejects | What the skill asks for |
|---|---|---|
| Opening | A first paragraph that fails to show the job was understood | "What you asked for": two or three sentences restating the need in the customer's own words, pulled from discovery |
| Scope | "Upgrade the HVAC system" | Specifics, such as the number and model of rooftop units to replace, the reconnections and the haul-away |
| Extra material | A mission statement, a "why choose us" section, stock photos of handshakes | Plain language throughout |
| Close | "we look forward to hearing from you" | One sentence containing an actual instruction |

The skill explains its choices. Customers scan a proposal to see whether the vendor actually understood the job, and the skill says that most proposals fail that test in the first paragraph. Scope, under the heading "What we'll do", covers quantities, equipment, locations, and sequence where it matters, so that a stranger could judge whether the work was finished. Padding is dropped because these owners sell to people reading on a phone between jobs; the skill holds that they win on being clear and responsive, and that a padded document undercuts both.

For the close, the skill's sample "Next step" reads:

```
Sign below and I'll order the units. Lead time is 3 weeks from deposit.
```

A dated signature block for both parties comes directly after it, and DocuSign fields go there when DocuSign routes the document.